The `Workflow` description, in Anthropic's orchestration mode example (Claude API, Python SDK, `claude-opus-5-6`), sets two paired rules for this custom multiagent tool. The default is opt-in: use it only when the user explicitly asks for a workflow or a system message confirms orchestration mode, the session-level switch for fan-out by default. While such a message confirms the mode is on, the opt-in is standing. A system message saying the mode is off brings the opt-in rule back. These switches are mid-conversation system messages, which require a model and platform that support them.